Interleaved thinking is a Claude API capability for requests that combine thinking with tool use. It lets Claude think in between tool calls. After a tool result comes back, Claude can reason about that result before it takes the next step. In a request that offers both a calculator tool and a database query tool, for example, thinking can happen after the query's result arrives and ahead of any calculation.